**Where do Claude project tag changes made through the Admin API get recorded, and is the record complete?**

They go to your organization's Compliance API Activity Feed. In the project tags beta, each request that changes something adds one activity, and its `type` shows what happened:

| Change | `type` |
| --- | --- |
| You add a value | `claude_project_tag_key_values_updated` |
| You set or remove tags | `claude_project_tags_updated` |

The feed can have a gap. When a request returns a `503` error but did make the change, the Activity Feed might have no activity for it. After a `503`, a missing activity isn't proof that the tags or values are unchanged.